Does a file name need a special marker or not? The developer of a home-inspection app is unsure after writing `system: ./prompts/researcher.txt` and getting an agent whose instructions were just that path.

The `ant` CLI for the Claude API treats two cases differently. A flag that expects a file path, such as `--file` on the upload command, takes the bare path:

```bash
ant files upload --file ./report.pdf
```

A string-valued field in a stdin document or a structured flag value expects content. To inline a file there, prefix the path with `@` and wrap it in quotes:

```bash
ant beta:agents create \
  --name "Researcher" --model '{id: claude-opus-5-6}' <<'YAML'
system: "@./prompts/researcher.txt"
YAML
```

The beta agent now receives the file's text as its system prompt. Use stdin documents only from origins you trust, since they can name any readable file.